**Q: `agent.custom_tool_use` event with no `evaluated_permission`. Treat as allowed?**

No. In the beta Claude Managed Agents API, `evaluated_permission` is the server's `allow`, `ask` or `deny` decision on a tool call, and a missing value is not a decision of any kind. The server may actually have refused the call. The field can be absent, for example, on events recorded before custom tools carried a permission policy.

Hold such a call and watch for a `session.status_idle` event whose `stop_reason.event_ids` includes the `agent.custom_tool_use` event's id. Run the tool only after that id is listed. The wait can be long and the listing may never come, and in that case the tool stays unrun. This rule covers only the absent case: when `evaluated_permission` is present, act on it immediately.